A data engineer stores a weather service's key so that her agent's outbound requests can use it. She throws away her own copy, planning to read the key back from the API's reply later.

That plan doesn't work. In the Claude API's Managed Agents beta, an `environment_variable` vault credential holds a secret that is substituted into the agent's outbound requests, and the secret value is write-only and never returned. The response to POST `/v1/vaults/{vault_id}/credentials` has an `auth` object with four fields: `type`, `secret_name` (the environment variable's name), `networking` (the outbound hosts the secret is substituted on) and `injection_location` (where in the request it is substituted). For example:

```json
{
  "type": "environment_variable",
  "secret_name": "WEATHER_API_KEY",
  "networking": {"type": "limited", "allowed_hosts": ["api.example.com"]},
  "injection_location": {"body": false, "header": true}
}
```

If she needs the key itself again, she has to keep it elsewhere.